Theory and execution are split across two files in the valuation stage of Anthropic's initiating-coverage skill, found in the equity-research plugin of the GitHub repository anthropics/financial-services. The Task 3 workflow document covers the steps to carry out. Anyone needing discounted cash flow theory and formulas, the details of the weighted average cost of capital (WACC) calculation, terminal value methods, or the theory behind comparable companies and precedent transactions is directed to the methodology file, `valuation-methodologies.md`.